`ANTHROPIC_WORK_SECRET`, `memory_sync_interval` and `memory_sync_deletions` are three identifiers tied to memory stores in Claude Managed Agents. They come up in the self-hosted sandbox setup, the one configured with `config:{type:self_hosted}`. Of the three, `memory_sync_interval` and `memory_sync_deletions` are settings that share the `memory_sync_` prefix, and `ANTHROPIC_WORK_SECRET` is the uppercase name involved alongside them.